The Linked Identity Terms, in Section 2, put a limit on how long a developer may hold Sign-In Data from Sign in with Claude, a beta service. Sign-In Data includes a user's name and email address. Two events create the duty to delete it: the user's account with the developer closes, or the user asks for deletion. The rule is to delete within 30 days after the account closes or at the user's request. One exception exists, for data that the law requires the developer to keep.